**A reviewer called my post-compaction trimming "sometimes wrong"**

*After each automatic summary from the Claude API, I rebuild my list as the summary block plus my three newest messages. When does that fail?*

With threshold compaction (beta, `compact_20260112` edit), that rebuild fails in two situations. The first is an async tool call still running at the `compaction` block, meaning its latest `tool_result` before the block has `status: "running"`. The second is a `tool_result` in one of the three retained messages that answers a call made earlier than those three.

Either way, the calls depend on the original messages. Skip the trim for this compaction: leave your list intact, append the response, and continue the request. Run both checks at every compaction.